A developer who wants a refused request retried on a different Claude model, without the application sending a second call, can hand that job to the Claude API. The API makes the retry and returns a single response for the whole exchange. Only safety classifier refusals set this off, and some refusal categories are excluded, in which case the refusal comes back. The capability is called server-side fallback. It is in beta and is configured with `fallbacks`, which under `server-side-fallback-2026-07-01` accepts either `"default"` or a list of 1–3 entries naming models.